During code review of a chess-coaching browser extension, a reviewer flags two TypeScript lines that the author considers interchangeable. The extension sends a position to a Claude Managed Agents session and displays the commentary. `openStream` and `sendMessage` are the app's helpers: one opens the session's SSE connection, the other posts a user message.

```ts
// Wrong
await sendMessage(sessionId, text);
const stream = await openStream(sessionId);
```

The order matters because the stream has no replay. Events emitted before it opens never arrive on it, so whatever the session emits between those two lines is absent from that connection. The stream-first pattern reverses them:

```ts
// Correct
const stream = await openStream(sessionId);  // opens SSE connection
await sendMessage(sessionId, text);
```

Events missed under the old order can still be read from `GET /v1/sessions/{id}/events`.